**Anything to watch for before adding refusal retries to a tool-using app?**

*Our assistant runs on the Claude SDK's tool runner with default settings. I'd like to attach the middleware that retries refusals on a second model. Will that just work?*

Not with the defaults. The feature you mean is client-side fallback, beta SDK middleware that resends a refused Messages API request to the next model in your list. Its retry fails when the refused request continues a message thread. The tool runner uses message threads by default, so an app on default tool runner settings is exposed to this failure even if your own code never mentions threads. The limit is about continuing a thread in general, so it also applies to thread-continuing requests that you send yourself, outside the tool runner.